Copying a retrieved Claude Platform user profile's enforcement fields back into an update request earns a `400`. The same happens on create, because `enforcement_status` and `enforcement_actions` are set by Anthropic, and including either is an error. Those fields describe Anthropic's restrictions and bans. Your own decision about the account, such as suspending it, goes in a separate field, `external_user_details.account_status`.